**One add-on for prospecting, outreach and pipeline work**

Prospecting, drafting outreach, shaping deal strategy, prepping for calls, keeping a pipeline in order and writing personalized messages are all covered by a single plugin in Claude Cowork. A seller who adds it gets a set of deal-cycle skills to start from, /call-prep among them. The plugin that bundles this work is called Sales.